**Rewriting status handlers from PHP to Java**

Nine of the ten per-status handlers for the Claude API keep their class names when code moves between the PHP and Java SDKs. For 400, 403 and 404 the names are `BadRequestException`, `PermissionDeniedException` and `NotFoundException`. For 409, 413 and 422 they are `ConflictException`, `ContentTooLargeException` and `UnprocessableEntityException`. Statuses 429, 504 and 529 map to `RateLimitException`, `GatewayTimeoutException` and `OverloadedException`. The location changes from `Anthropic\Core\Exceptions` to `com.anthropic.errors`. Status 401 needs a rename, from PHP's `AuthenticationException` to Java's `UnauthorizedException`.

```java
import com.anthropic.errors.UnauthorizedException;
```